`../android/references/android-reference-map.md` is the file that the Zoom plugin's Android Meeting SDK reference recommends for two jobs: interface discovery and version drift checks. The path is given as it appears in `skills/meeting-sdk/references/android.md`, the pointer file for Android Meeting SDK questions. That pointer file belongs to the Zoom plugin for Claude, located at `partner-built/zoom-plugin` in the anthropics/knowledge-work-plugins repository on GitHub.